Every program is described a single time, in the place where it matters most, and other mentions give just its name and the new point. Around that rule stands a fixed set of contents: a bottom line, a single main rivals table, what current standard of care achieves, different targets aimed at the same clinical outcome, the landscape at expected launch, combination threats, withdrawn or failed programs with lessons for the drug being mapped, and gaps. Finding no withdrawals or gaps must be stated. The asset-comps synthesis phase in `anthropics/life-sciences` requires all of this.